**Self-hosted sessions: three ways to use an MCP server**

A session on a self-hosted environment in Claude Managed Agents (beta) runs its tool calls on your infrastructure through a worker process. For MCP access it has these options:

- Use a public MCP server.
- Use a private server through an MCP tunnel, which handles how Anthropic reaches servers in your network.
- Avoid the tunnel by wrapping the MCP server as custom tools that your worker serves.

Pairing self-hosting with a tunnel is the setup for keeping execution and tool access both within your boundary.